**Q: New to the Anthropic C# SDK here. I keep seeing "compaction" mentioned. What was added for it, and can the tool runner trigger it?**

Compaction support arrived in two consecutive releases of the Anthropic C# SDK. Version 12.48.0 (2026-09-15) added the API pieces: a `compaction` parameter and signed compaction blocks. Both were released as beta.

Three days later, version 12.49.0 (2026-09-18) added a method to the SDK's tool runner:

```csharp
CompactBeforeNextTurn()
```

So the answer depends on which part you need. The `compaction` parameter and the signed blocks date from 12.48.0, while `CompactBeforeNextTurn()` on the tool runner requires 12.49.0 or later. If you have 12.48.0 and the method is missing from your tool runner, you are one release short.